**Runbook: checking a schema from the shell with `ant messages create`**

**Purpose.** Confirm that a schema for JSON outputs produces the fields a downstream job expects. JSON outputs is the Claude API feature, set through `output_config.format`, that makes Claude's response follow a schema.

**Step 1. Send the request.** The `ant` CLI accepts the request as YAML in a heredoc:

```bash
ant messages create <<'YAML'
model: claude-opus-5-6
max_tokens: 1024
messages:
  - role: user
    content: >-
      Extract the key information from this email: John Smith
      (john@example.com) is interested in our Enterprise plan and wants
      to schedule a demo for next Tuesday at 2pm.
output_config:
  format:
    type: json_schema
    schema:
      type: object
      properties:
        name: {type: string}
        email: {type: string}
        plan_interest: {type: string}
        demo_requested: {type: boolean}
      required: [name, email, plan_interest, demo_requested]
      additionalProperties: false
YAML
```

**Step 2. Review the schema.** Under `format`, `type` is `json_schema`. The schema is an object with four properties, every one of them repeated in `required`, and `additionalProperties` is `false`.

**Step 3. Find the JSON.** It arrives in the text content block of the response. For this email, `claude-opus-5-6` returns JSON like the following:

```json
{
  "name": "John Smith",
  "email": "john@example.com",
  "plan_interest": "Enterprise",
  "demo_requested": true
}
```

**Step 4. Compare only what the schema covers.** The schema constrains Claude's direct output and nothing else. If the production version of the request involves thinking or tools, the thinking, tool calls and tool results are not expected to match these four fields. Claude can reason freely and still deliver the structured JSON as its final response.